An eval sweep, meaning a comparison of different model or `effort` choices against the project's eval, is something a code-based Claude API cost profile asks about. The profile writes down the model named in the request code and the `effort` level in use, then asks whether either one was ever swept in this way. If `effort` is not set, the profile looks up the model's default level, because that default differs by model and changes across releases.